Editors at a hiking-guide publisher like to approve every partial trail write-up before it's continued. Bulk results land in the afternoon, and approvals trickle in over the next day or two.

That delay is a problem for Resumable Messages, the Claude API beta (header `resumption-2026-10-08`) that continues a paused turn with a token. A token lasts 24 hours, and the clock starts when that request's own response completes, not when the Message Batch ends. A write-up that paused early in a long batch has already used part of its time, so its token can expire soon after the batch ends.

The publisher should submit the follow-up batch as soon as results arrive and move the review to the finished text. How long the new batch runs isn't a concern, since the token only has to be valid when that batch is created.